A paid lever is a latency change that adds cost to a Claude application, such as fast mode or pre-warming. The "no extra cost" limit in `/claude-api latency-optimize` still lets one be tested, provided it is paired with savings that could bring total cost per task back to today's level or lower. A smaller model and fewer output tokens are examples of such savings. Only the most promising pairings are tried, and only inside the approved testing budget.